**Interrupting usually gets a reaction out of a session, but this one hit its spend cap and ignores me. What actually wakes it?**

Only a budget update does. A Claude Managed Agents session that reaches its spend cap pauses with `stop_reason.type` `budget_reached` on its `session.status_idle` event. The state isn't terminal, yet no event can resume it. A `user.interrupt` sent during this pause is accepted and ignored, and it never appears on the stream.

To continue, change the session's `budget` (usually by raising it) or remove it. The amount is in cents, so "500" is $5. If you don't plan to touch the budget, break out of your stream loop and treat the session as done.